During code review at a language-exchange startup, a colleague spots this plan: send a list of idioms to Claude in bulk, then zip the answers with the original list so that the first answer goes to the first idiom.

That pairing is unsafe. Results from the Message Batches API arrive in any order, so position says nothing about which request a result answers. The reliable link is `custom_id`, the label that the caller sets on each request with `BatchCreateRequest::builder().custom_id(id)`. In the Anthropic Rust SDK it comes back as `line.custom_id`.

```rust
let mut results = batches.results(&batch.id).await?;
while let Some(line) = results.try_next().await? {
    let id = line.custom_id; // look up the idiom by this id
    println!("result for {id}");
}
```

The reviewer suggests keeping a map from each `custom_id` to its idiom and using `id` as the lookup key when saving an explanation.